The `/cold-start-interview` skill, part of the litigation-legal plugin in Anthropic's claude-for-legal repository, puts two tooling questions to solo lawyers. The first asks which case management software they use, listing Clio, MyCase, PracticePanther, Smokeball, Rocket Matter, paper files, spreadsheets or other. The second asks where matter documents actually live, with Google Drive, Dropbox, OneDrive, the local filesystem and the case-management tool's own storage given as options.